Code that loops over every tool in a streamed Claude API request to switch on unbuffered input has to skip some entries. A user-defined tool such as `write_file` can take the setting. The entries for `code_execution`, `mcp_toolset`, `web_search` and other server tools cannot, since the field is not valid there. The field in question is `eager_input_streaming`, and only user-defined tools should have it set.